Hannah administers developer tools at a logistics company. Her team approves MCP tools one at a time through a `PreToolUse` hook that holds an allowlist. She built the list from what `/mcp` shows, and now a developer asks whether it covers the link between the Claude Code CLI and VS Code.

It doesn't yet. The CLI connects to VS Code through a local MCP server named `ide`, which the Claude Code VS Code extension runs. Nobody configures this server, so it is hidden from `/mcp`, and a list built from that command misses it.

An organization that allowlists MCP tools with a `PreToolUse` hook has to account for the `ide` server's tools in the hook. The two that the model can see appear to hooks as `mcp__ide__getDiagnostics` and `mcp__ide__executeCode`, so Hannah decides how her hook treats each name.